**Exercise: finish the unlink script (Python, `httpx`)**

Signing in with Claude is a Beta Service, and its endpoints can change. An app ends a user's sign-in connection, the lasting link to that user's Claude account, by POSTing JSON to the revocation endpoint.

*Task.* Write a script for a client that authenticates with a client assertion. It must send `token` (the newest refresh token), `client_id`, `client_assertion_type` and `client_assertion`; load the assertion from a file; keep failed response bodies out of logs; and tell a real unlink apart from a request that changed nothing.

*Solution.*

```python
import os
from pathlib import Path

import httpx

assertion = Path(os.environ["CLIENT_ASSERTION_FILE"]).read_text().strip()
body = {
    "token": os.environ["USER_REFRESH_TOKEN"],
    "client_id": "clid_01ABcDeFgHiJkLmNoPqRsTuV",
    "client_assertion_type": "urn:ietf:params:oauth:client-assertion-type:jwt-bearer",
    "client_assertion": assertion,
}
response = httpx.post("https://auth.claude.com/v1/oauth/revoke", json=body, timeout=10)

if not response.is_success:
    try:
        error = response.json().get("error")
    except ValueError:
        error = None
    code = error if isinstance(error, str) else ""
    raise RuntimeError(f"Revoke failed: {response.status_code} {code}")

ended = response.json()["revoked_connection_ids"]
print(ended if ended else "Nothing was unlinked")
```

*Marking notes.* Raising with the full response body loses marks; the message should hold `response.status_code` and the `error` string alone. The `except ValueError` branch handles a body that is not JSON, and the `isinstance` check drops an `error` value that is not a string.

Stopping at `is_success` also loses marks. Evidence of an unlink is an ID such as `ocon_01HV9Z` in `revoked_connection_ids`. An empty list can mean that the connection had already ended or that the token falls outside the sign-in revocation rules. Where the link might still be active, unlink it in the Claude Console or have the user do so on claude.ai.